**I assumed `claude rm` and deleting from Claude Code's agent view were the same thing. Are they?**

Not when the session has uncommitted work. A background session in a git repository normally edits files in an isolated git worktree that Claude creates under `.claude/worktrees/`, and the two deletion routes treat that worktree differently.

Pressing `Ctrl+X` twice on the row in agent view (the `claude agents` screen, in research preview) removes the worktree, and any uncommitted changes go with it. Commit whatever you want to keep before you press those keys.

`claude rm <id>` is more cautious. If the worktree has uncommitted changes, it keeps the worktree, and the session's row stays in the list as well. In both cases, the transcript of a deleted session remains available through `claude --resume`.